**Why only trusted repositories should be mounted**

Mounting a GitHub repository into a Claude Managed Agents (beta) session can give the agent instructions as well as code to work on. Skill files in the repository become agent instructions without anyone reviewing them, and text there can direct any tool the agent has. For that reason the advice is to mount a repository only when you trust it. The loading happens for agents with the `read` tool, and the skills come from the repository's `.claude/skills` directory.